**Test plan: replacing Claude Sonnet 4.5 with Claude Sonnet 5.5**

*Reason for the work.* Anthropic announced the deprecation of Claude Sonnet 4.5 (`claude-sonnet-4-5-20250929`) on September 30, 2026. Retirement on the Claude API was scheduled for November 30, 2026, and the recommended replacement was Claude Sonnet 5.5 (`claude-sonnet-5-5`). The cases below encode behavior announced at that model's launch on September 28, 2026.

| Case | Input sent with `claude-sonnet-5-5` | Expected result |
|---|---|---|
| 1 | `tool_choice` of type `any` | 400 error |
| 2 | `tool_choice` of type `tool` | 400 error |
| 3 | The `computer_20251124` computer use tool, on the Claude API or Claude Models on Google Cloud (Google managed) | Not accepted |
| 4 | Advisor tool with Claude Opus 4.8, Claude Opus 4.7, or Claude Sonnet 5 as the advisor | Rejected |
| 5 | A Claude Sonnet 5.5 thinking block sent from an unrelated account | Request succeeds without the block |

*Notes on cases 1 and 2.* Both types are forms of forced tool use. Any code path that sets either one has to be rewritten before the cutover.

*Note on case 4.* Run it three times, once per rejected advisor model.

*Note on case 5.* A success status does not prove that the model received the block. Claude Sonnet 5.5 thinking blocks worked only in the account that produced them or in an account linked to it. When a different account submitted one, the API removed it before the model saw it. Blocks from earlier models, Claude Sonnet 4.5 among them, were not affected by this rule, so old fixtures will not exercise it.